**Recovering when the API refuses a thinking block**

A 400 from the Claude API can mean a replayed thinking block no longer matches its conversation, on models with preserved thinking such as Claude Opus 5.5. How much to remove depends on the history. Where it contains `role: "system"` messages, or two consecutive messages with the same role, all thinking goes. Otherwise the rejected block and every thinking block after it go. The harness must also record the removal, or the next request would replay the refused blocks. This recovery is called strip-and-retry.